**The page size that disappeared from a batch dashboard**

An internal dashboard at a translation agency lists message batches with `limit: 20`. After a developer adds one undocumented value through the `query` request option, the limit is no longer sent.

The Anthropic TypeScript SDK (`@anthropic-ai/sdk`) treats these request options as replacements, not additions. `query` takes the place of any query parameters that the method would send, so repeat them inside it:

```typescript
const page = await client.messages.batches.list(
  { limit: 20 },
  { query: { limit: 20, baz: "value" } } // baz is a placeholder
);
```

The `body` option behaves the same way and swaps out the whole body. Used on `client.messages.create()`, it drops `model` and `messages`. To add a single undocumented field to that call, write it among the normal parameters with a `// @ts-expect-error` comment above it.